Claims inside a token that has not been verified cannot be trusted, so the Claude Tag gateway sample leaves the subject out of its authorization log line whenever a token is absent, malformed or fails verification. The reason written for those cases is `invalid_token`. A different situation arises when the gateway cannot fetch the key set of the token's issuer. The caller then receives a 503 response, and the log gives the reason as `verification_unavailable`.